Failures of Delete project, the Compliance API call that Claude Enterprise organizations use to remove a project, can leave two different states behind. For a project in claude.ai's new projects experience, a 409 Conflict caused by a blocking session means that the call deleted nothing. A 429, or a 503 that carries no error code, can instead arrive midway, once some of the project's sessions have already been deleted. Those sessions are not restored.